**Q: This cease-and-desist looks like junk. Can we just bin it and move on?**

You can decline to answer in some cases, but you cannot bin it. The cease-desist skill in the ip-legal plugin of Anthropic's claude-for-legal repository calls this option D, "Ignore (and preserve)." It fits when the claim is frivolous, the sender has no apparent capacity to sue, and the deadline has no legal consequence.

The skill lists real tradeoffs. Silence can be used as non-denial in some contexts, a filing may follow, and a legal hold is required regardless. The next step is to issue that legal hold through the matter-level process, log the demand, and then move on.